One way to tell Claude Platform's OpenTelemetry tracing kinds apart is by the work each asks for. If the steps are a language-specific install command followed by tracer provider setup, you are configuring SDK tracing. If the step is adding a destination, either in the Console or by calling the Admin API, you are configuring API tracing.